Carl Johnson, a sales development leader at Anthropic, named the biggest effect of the company's buying agent in an article dated September 30, 2026. The buying agent is a Claude-powered chat assistant built on Claude Managed Agents (beta) that answers prospective customers and passes larger or more complex deals to sales reps. By Johnson's account, the most impactful change was on the rep side: reps got more informed leads, turned those leads into sales opportunities more often than they had with the old contact form, and closed about five days faster.